# Code review: an unattended Claude Code script

```bash
claude plugin update formatter
claude -p "Summarize the open issues"
```

The catalog entry for `formatter` declares a `headersHelper`, and so does an MCP (Model Context Protocol) server in the project's `.mcp.json`. The author also plans to add `--max-budget-usd` and to use persistent retry mode.

**Line 1: expect a prompt.** Claude Code 2.1.238 (August 20, 2026) allowed a url plugin marketplace or catalog entry to name a command that mints HTTP headers, such as a short-lived token, for catalog and same-origin archive fetches. An entry's helper runs only on install or update of that plugin, after its command is shown, and `claude plugin install` and `claude plugin update` ask `[y/N]`. Pass `-y` when nobody is there to answer:

```bash
claude plugin update formatter -y
```

**Line 2: print mode has no trust exemption.** Version 2.1.238 made an MCP `headersHelper` in a project `.mcp.json` depend on the folder's trust dialog having been accepted, including under `claude -p`. The same condition covered inline MCP servers in project or `--add-dir` agent files. Accept the dialog for this folder before relying on the script.

**Budget flag.** Version 2.1.239 (August 21, 2026) made `--max-budget-usd`, like `/cost` and the status line, count the 1.1× US-only-inference premium for data-residency workspaces. Allow for that factor if the script runs against one.

**Retry mode.** The script should handle a prompt failure. In 2.1.239, `CLAUDE_CODE_RETRY_WATCHDOG` was changed so that out-of-credits errors and organization spend-limit errors end the attempt at once, where they previously waited indefinitely for a reset.